Rafael is wiring a Workspace roster lookup into a low-code automation tool at a property management company. The tool's HTTP step has a form for headers, and he wants to know whether a version header belongs there and what value it should hold.

The Claude API's List Workspace Members endpoint, part of the beta organization endpoints, accepts a header named `anthropic-version`. Its value is a string, and the header is optional for this endpoint. The reference example for the call does send it, with the value `2026-10-21`. To mirror that example, Rafael enters the header name and value in his form, which is equivalent to this request:

```bash
curl https://api.anthropic.com/v1/organizations/workspaces/$WORKSPACE_ID/members \
    -H 'anthropic-version: 2026-10-21' \
    -H "Authorization: Bearer $ANTHROPIC_API_KEY"
```

The second header in that request carries his API key as a Bearer token.